**What are my options for attaching files to a Claude Managed Agents session from Ruby, and does timing decide which one I use?**

There are two, and timing is the difference. Both start from a file uploaded with `client.beta.files.upload`. When the session doesn't exist yet, put the file in the `resources:` array of `client.beta.sessions.create`. When the session is already open, attach an additional file with `client.beta.sessions.resources.add`:

```ruby
# at creation
session = client.beta.sessions.create(
  agent: agent.id,
  environment_id: environment.id,
  resources: [{type: "file", file_id: file.id, mount_path: "/data.csv"}]
)

# or, on a session that is already open
resource = client.beta.sessions.resources.add(
  session.id,
  type: "file",
  file_id: file.id
)
```

The `add` call returns a resource object with its own ID, such as `"sesrsc_01ABC..."`.